**`404` from the transparency log endpoints**

`404` is what every endpoint of the Access Transparency transparency log (beta) returns until Anthropic records your organization's first Access Transparency event, which creates the log. During that period `axt-verify` exits with status `3`, and this is expected. It stops being expected when the Activity Feed has shown an Access Transparency event and the endpoints continue to answer `404` more than a few days later. Escalate at that point, whether or not the event carries a `transparency_log_leaf_index`, the field giving its position in the log.